# Decision guide: which Anthropic Java SDK version a Managed Agents project needs

Claude Managed Agents features reached the Anthropic Java SDK in stages during September and October 2026. Find each feature that the project depends on, then choose a version no older than the highest one found.

**The agent uses auto mode tool permissions.** Version 2.63.0 (2026-09-15) listed them among its features, and 2.62.0 (2026-09-10) had carried the same entry.

**The code filters the events list by type.** Typed event type values for that filter came in 2.66.0 (2026-09-28).

**The app has to tell why a session went idle or failed.** Version 2.67.0 (2026-09-30) added a refusal stop reason and `stop_details` to session idle events. It also added repository error types to session errors.

**The agent's `web_fetch` tool config sets `url_sources`.** For Managed Agents this field arrived in 2.69.0 (2026-10-07). It is easy to confuse with the earlier 2.63.0 entry, which added `url_sources` to the web fetch tool without mentioning the Managed Agents config.

**The design involves several agents or threads.** Workflows, multiagent configuration and thread status filtering all came in 2.71.0 (2026-10-09).

**The agent definition includes `execution_identity`.** That field was added to agents in 2.72.0 (2026-10-14).

As an example, a team that handles refusals on idle events and configures `url_sources` for `web_fetch` needs at least 2.69.0. If the same team later adds multiagent configuration, the floor rises to 2.71.0, and using `execution_identity` raises it to 2.72.0.